**How do I hit Zoom's GraphQL API straight from the command line?**

Send a POST to `https://api.zoom.us/graphql`. The GraphQL reference in the rest-api skill of the partner-built Zoom plugin (in Anthropic's `knowledge-work-plugins` repository) shows this cURL call against the beta API:

```bash
curl -X POST https://api.zoom.us/graphql \
  -H "Authorization: Bearer ${ACCESS_TOKEN}" \
  -H "Content-Type: application/json" \
  -d '{
    "query": "query { users(first: 10) { edges { node { id email } } } }"
  }'
```

Two headers go with the request: `Authorization: Bearer ${ACCESS_TOKEN}`, which carries your OAuth access token, and `Content-Type: application/json`. The body is JSON with a `query` string holding the GraphQL text. This example asks for the `id` and `email` of the first 10 users.